A backend developer building an internal dashboard notices that a role's permission rows do not all carry the same identifiers: some name a connector, others an organization. He asks whether the data is inconsistent. It is behaving as designed. In the `anthropic_rbac_role_permissions` data source of the Anthropic Terraform provider (public beta), `items.resource` is a tagged union, meaning one object that can be any of several kinds. According to the provider's documentation, `type` names the kind of resource and determines which identifier fields are present.

There are five kinds: `all_connectors`, `connector`, `connector_scope`, `connector_tool` and `organization`. Each one is a read-only nested attribute under `resource`. His dashboard should therefore work out a row's kind first and only then read the identifiers belonging to it, such as `connector_id` for a `connector` row.